**Product wants customers to see step-by-step activity from our Claude agent, but nobody wants pages of reasoning in the UI. Do I have to filter it out myself?**

The Messages API does that separation for you. With `thinking.display` set to `"updates"`, the reasoning blocks come back empty, and text appears only in the progress updates, the short notes that Claude writes between tool calls. Show each thinking block that has text as a status line, and no reasoning reaches the screen.

```python
thinking={"type": "adaptive", "display": "updates"},
betas=["thinking-display-updates-2026-08-18"],
```

The setting is in beta, so that beta value goes with each request, and it needs a supported model such as `claude-opus-5-5`. If the product team later decides that customers should see the reasoning as well, show a summary of the thinking instead.